The Claude in Chrome side panel reads the tab you are on with no extra setup. Some tasks have a further requirement: those that need your local files, those that need your computer, and those where Claude drives Chrome from another surface. For these, the Claude Desktop app must be open and connected. The requirement holds even though the side panel's Claude Cowork session runs in the cloud.